**Q: Typed arrow characters are fine on a banker's slide, aren't they? Also curious what Claude does about leftover brackets or a missing logo.**

Typed arrows are not fine under the pitch-deck skill in Anthropic's financial-services repository. Its Common Failures table says text arrows (→, ⟹) should be replaced with PowerPoint shape objects, and it refers to `xml-reference.md` for arrow shapes. Any `[brackets]` still on the slides are unfilled placeholders, and Claude is to search for and replace all of them. A missing logo should be supplied from the task files. If no logo was provided there, the skill has Claude flag that to the user.